**`seed.py` in `mongodb_on_cma`**

`seed.py` is the fixture loader of the `managed_agents/mongodb_on_cma` package in Anthropic's claude-cookbooks repository. That package is the setup boilerplate for the cookbook "Fraud Review Agent with MongoDB Atlas and Claude Managed Agents". The module loads the cookbook's plaintext fixture, which is stored outside the package directory at this relative path:

```
../example_data/mongodb_on_cma/
```

It is one of the pieces that the notebook imports rather than reads.